Onboarding, meeting prep, portfolio reviews, proposals, and compliance reviews are the five advisor tasks handled by one Anthropic plugin, which comes with an audit trail and review steps already built in. The wider product links to an advisor's CRM (customer relationship management), planning, portfolio, and custodian systems. That product is Claude for Financial Advisors.